**What to send an administrator when Claude Desktop's SSH setup keeps failing**

The remote machine's administrator needs two things from you: the complete error message with its code left in, and Claude Desktop's logs. Hand these over when a setup failure such as `Couldn’t set up Claude Code on <host>` repeats, or when its only advice is to retry or to ask the administrator. There is also a check you can make yourself. When the message shows neither `[CLI_UNRESPONSIVE]` nor `[LINE_NOT_RUN]` in square brackets, compare the machine against Desktop's remote machine requirements.